On older Claude models that came before adaptive thinking, a developer turns on extended thinking by giving the model a fixed token budget. Two rules bound that number in the Claude API: it cannot go below 1024, and it has to stay under `max_tokens`. With `max_tokens=16000`, for example, a budget of 16000 breaks the second rule and 8000 meets both. The number goes in `budget_tokens`, next to the `enabled` type, as in this Python argument:

```python
thinking={"type": "enabled", "budget_tokens": 8000}
```